# How to rotate the secret of a Claude Code self-hosted environment

A self-hosted environment runs Claude Code cloud sessions on infrastructure your organization operates, using runner processes you deploy. The feature is in public beta on Team and Enterprise plans. Runners start with the environment secret, which the claude.ai admin UI labels an environment key.

## Check which procedure applies

There are three reasons to replace the secret: you suspect it leaked, you lost it, or you want to rotate it. The steps here cover a lost secret and a planned rotation. For a possible leak, follow the steps for a suspected compromise in the Claude Code "Deploy to production" guide instead.

## Steps

1. Have someone with the Owner role open the **Cloud environments** page at claude.ai/admin-settings/cloud-environments.
2. The Owner opens the environment's **Configuration** tab and selects **Issue new key**.
3. Roll the new secret out to your runners. One way to write it on a host keeps it out of shell history. Run the command below, paste the value, press Enter, then press Ctrl-D. The `/etc/claude` path needs root, and the file is readable only by the user who creates it.

```bash
(umask 077 && cat > /etc/claude/environment-secret)
```

4. Once the rollout is done, the Owner revokes the old secret on the same **Configuration** tab.

## What follows the revocation

Any runner that started with the old secret fails its next authenticated poll, logs `poll auth failed`, and exits. Start those runners again with the new secret, or let an orchestrator restart them. A production fleet should already run under an orchestrator that restarts a runner on exit and lengthens the wait between restarts when the runner keeps exiting right after it starts.